A regional radio network's Claude Platform organization stores no prompts or responses. Its show-notes generator, ad-script drafter and weather-brief writer each have a workspace. The ad team wants the network's own encryption key, and a developer starts estimating the cost of changing retention for all three products.

Only one workspace has to change. An organization on legacy zero data retention (Legacy ZDR) can use customer-managed encryption keys (CMEK) in a workspace that it switches to **Standard data retention**, which is 30 days. The other workspaces keep Legacy ZDR. So the ad-script workspace switches and gets the key, while show notes and weather briefs stay as they are. The switch carries a lasting condition: once the key is attached, retention in the ad-script workspace can't be turned off, and returning to no retention means creating a new workspace and moving the traffic to it.